Adding up every award on a list of grant targets produces a raw total that takes no account of how realistic the wins are. To judge how much of the list is lottery tickets, a researcher can compare that total with a realism-adjusted figure and look at the size of the gap. On the grant options chart that Claude creates in chat on Claude.ai, that figure is shown at the top, in the expected-value card.